**Planning a pilot: releasing a plugin to one team in Claude Enterprise**

An operations lead wants to offer a new organization-owned plugin to the finance team first, then judge whether to widen access. The Plugins API handles publishing and access, and four other parts of the platform supply what it does not. The API is limited to Claude Enterprise: Claude Platform (Claude Console) organizations and organizations with HIPAA readiness enabled cannot use it.

**Week 0: credentials.** The lead asks the organization's primary owner for a scoped Enterprise Admin API key, since the primary owner is the person who creates it. `GET` endpoints accept `read:plugins`, while `POST` and `DELETE` endpoints accept `write:plugins`.

**Week 1: audience.** An installation setting states who can use the plugin, either organization-wide or for one group. The finance group's ID begins with `rbac_group_` and comes from the group endpoints of user management. The lead then sets access with:

```
POST /v1/organizations/plugins/{plugin_id}/installation_settings/{target}
```

**Week 1: confirmation.** The change appears as a `plugin_installation_preference_updated` event, queried through the Compliance API Activity Feed. That event identifies the plugin by `name` and `marketplace_id`, not by `id`. Writes made with the key are attributed to an `api_actor` carrying its `apikey_` ID.

**Week 4: adoption.** To learn which plugins and skills members use and how often, the lead turns to the Analytics APIs. Usage reporting is their job, and the Plugins API does not provide it.